An operations lead named Hana wants to know which colleagues actually kick off Claude's automated work. Her export shows many rows with no owner at all, so she has been asking around in Slack.

Those rows come from the Compliance API's List remote sessions endpoint (`GET /v1/compliance/apps/sessions/remote`), which lists Cowork sessions that run in Anthropic-managed cloud environments. A session owned by an automated agent has a null `user`, but it has a separate field for the person behind it. `started_by_user` is an object with `id` and `email_address` naming the user who initiated an agent-owned session, for example by mentioning Claude in Slack or via a scheduled trigger.

The field is null in two cases. For a user-owned session, the session's `user` started it, so Hana reads `user` instead. For an agent session with no human initiator, there is nobody to name.